A sizeable `CLAUDE.md`, the instruction file Claude Code loads for a project, costs Claude for Enterprise customers full tokens once per session, plus once after any idle gap long enough for the prompt cache to expire. It does not cost full tokens on every message. In the Enterprise usage dashboard, its footprint shows up almost entirely as cache-read tokens rather than standard input tokens. A lean file is still worthwhile for context-window space and signal-to-noise, but rationing lines purely to control per-message spend is unnecessary.